**Quick status check on Claude token counting for our feature inventory: maturity level and data retention?**

For maturity, Claude's token counting feature, which reports how many input tokens a message contains before you send it, has stable status rather than beta. For data retention, it is eligible for zero data retention, usually shortened to ZDR. Record one qualifier next to that entry: restrictions apply to Covered Models, so ZDR eligibility is not unconditional across every model. On the Claude API the feature is the `messages/count_tokens` method, and it is supported for all active models.